# Glossary of spending and length limits on Claude Platform

**`max_tokens`.** A request parameter on the Claude API that bounds how long a single response can be. It sets a ceiling and carries no price of its own: the bill covers the tokens that were generated, so a roomy value adds no cost unless the room is used.

**Thinking and the cap.** Thinking tokens are counted against `max_tokens`, and many Claude models think by default. With a tight value, a response can stop before any text appears, even when the expected reply is a single word. Lower effort usually produces fewer tokens.

**Session budget.** A dollar cap on one Claude Managed Agents session. The amount is written in cents, so "500" means $5. The platform enforces it as a hard stop on spend, and it is usable with any model that has a list price.

**List cost.** The quantity that a session budget is measured against. The platform meters three things into it: tokens, web searches, and the time the session runs.

**`budget_reached`.** The `stop_reason` value of a Claude Managed Agents session that has hit its budget. The pause comes at the cap or a fraction beyond it. Raising the budget lets the session continue.

**Deployment budget behavior.** When a Claude Managed Agents deployment starts sessions, each one receives the same budget.

**Workspace spend limit.** The final backstop behind the two caps above. `max_tokens` and the session budget do different jobs, one governing a response's length and the other a session's spend, so each is set where it applies, with the workspace limit behind both.